Every stored reasoning block in a car-repair diagnostic assistant gets a home-made "written by" tag. The developer assumes she must send this tag to the Claude API so that it knows which model wrote what after a mechanic's session moves between `claude-opus-5` and `claude-fable-5-1`.

The API already has that information. A `thinking` block, which holds a model's reasoning, carries a `signature`, and the signature records the model that produced the block alongside the conversation record and the previous thinking block. Under preserved thinking, the API uses the recorded model to decide whether the model now reading a replayed block can read it. She only needs to keep the blocks intact in `messages`.

One exception concerns the conversation record: an older model's block, such as one from Claude Opus 5, carries no conversation record for Claude Fable 5.1 to compare, so an edit before that block does not invalidate it.